**We want one helper function that adds the geography setting to any Claude request body, whether it's for the Messages API or Managed Agents. Will a single code path work?**

It needs a branch, because the two APIs put `inference_geo` in different places. The Messages API reads it as a top-level request parameter. Claude Managed Agents reads it only from inside the `model` object and never from the top level.

For the Managed Agents branch, the helper should turn a bare model string into an object and add the field there:

```json
{"id": "claude-opus-5-6", "inference_geo": "us"}
```

That object becomes the value of `model`. In Managed Agents, the field accepts `"us"` or `"global"`, and setting it on a model without geographic inference pinning returns a 400 error.